**End-to-end evaluation in the Claude Cookbook RAG guide**

The end-to-end evaluation in the Claude Cookbook retrieval augmented generation (RAG) guide, published July 2, 2024, works through 100 questions and prints running accuracy as it goes. In this recorded run, with Claude 3 Haiku generating and Claude 3.5 Sonnet judging, each question took about 5 to 8 seconds. The halfway checkpoint read:

```
Processed 50/100 questions. Current Accuracy: 0.8000
```

Absolute values will differ when the notebook is re-run on current models.